**Q: A teammate says a one-line change can't be a serious round when we're tuning our Claude app against an eval, and that we should ship bigger diffs. Is he right?**

No. In eval hill-climbing, a change is measured by its effect on the metric, not by the length of its diff. One missing fact added to the prompt, a new tool or a different `effort` setting can be the whole fix.

He may be thinking of the advice to fix a behavior at its root rather than reword a line. That advice is about addressing the cause so that the effect exceeds the eval's noise floor, the run-to-run variation in score. A tiny edit that removes the cause qualifies. Inflating a change to make it look substantial does not.